**`CLAUDE_CODE_MAX_CONTEXT_TOKENS` and unrecognized model IDs**

`CLAUDE_CODE_MAX_CONTEXT_TOKENS` sets a context window size for Claude Code. Claude Code 2.1.325 (November 13, 2026) widened its reach so that it also sets the context window of model IDs that Claude Code does not recognize, provided they start with `claude-`. An example is `claude-sonnet-latest` as offered by a gateway.